Which key goes where? That is the question facing the one engineer behind a podcast transcription service, whose agent server logs `sealed under a different encryption key` after she went back to an earlier release. She has several keys in her notes and two variables to fill.

Self-hosted Claude Managed Agents has a rule for each variable. `CMA_STORE__CREDENTIALS_ENCRYPTION_KEY` always takes your newest encryption key. `CMA_STORE__CREDENTIALS_ENCRYPTION_KEYS_RETIRING` depends on what you are doing:

- **Redeploying the old release:** use the value from the new release, if it has one.
- **Restoring a backup:** use the encryption key that the server had when you took the backup.

Set both in the `cma-server-keys` Secret on Kubernetes or in the old `.env` on Docker Compose, then start the old server again.